**Q: Just checking: if I want my Claude Code plugin's slash command to show a one-line summary in /help, that comes from `description` in the frontmatter?**

Yes. The example-plugin in anthropics/claude-plugins-official documents `description` as the "Short description shown in /help". You set it in the frontmatter, the YAML block at the top of the command's Markdown file. The plugin's legacy example command, `commands/example-command.md`, fills it in this way:

```yaml
description: An example slash command that demonstrates command frontmatter options (legacy format)
```

The plugin's README shows the same field in its template for a user-invoked skill, where the placeholder reads `description: Short description for /help`.